**List Skill Versions on Claude Platform on AWS**

List Skill Versions (beta) on Claude Platform on AWS uses the regional host `aws-external-anthropic.$AWS_REGION.api.aws`. The request is signed with SigV4 through curl's `--aws-sigv4` option, using the AWS access key pair given to `--user`. It also sends the session token in `x-amz-security-token` and the workspace in `anthropic-workspace-id`.

```bash
curl https://aws-external-anthropic.$AWS_REGION.api.aws/v1/skills/$SKILL_ID/versions \
    -H 'anthropic-version: 2026-10-21' \
    --aws-sigv4 "aws:amz:$AWS_REGION:aws-external-anthropic" \
    --user "$AWS_ACCESS_KEY_ID:$AWS_SECRET_ACCESS_KEY" \
    -H "x-amz-security-token: $AWS_SESSION_TOKEN" \
    -H "anthropic-workspace-id: $ANTHROPIC_AWS_WORKSPACE_ID"
```